**Form Design & Copy and Poptin**

Form Design & Copy, the form plugin that Automations.app lists in the Claude plugin marketplace, includes guidance on Poptin embedded forms. The listing's wording is "Includes optional Poptin embedded-form guidance," so this part is optional. It sits beside the plugin's main work of designing website forms and writing conversion-focused copy for them.